Lukas, a data analyst, followed along to the last line of a Python file that offers weather alerts and forecasts to an AI assistant. The code is finished, and he is staring at a terminal, unsure which command brings it to life.

His file is the weather server from the Model Context Protocol (MCP) Python tutorial, whose project is set up with the `uv` tool. He starts it with:

```bash
uv run weather.py
```

Once started, the server listens for messages from MCP hosts. A host is the application the server connects to, and the tutorial uses Claude for Desktop, though servers can connect to any client. The server needs Python 3.11 or higher and the Python MCP SDK 2.4.0 or higher. To try `get_alerts` and `get_forecast` from Claude for Desktop, Lukas next adds the server under `mcpServers` in `claude_desktop_config.json`.